"I have two things to push into this chat page, and I can't tell when each should go in," says Amara, an engineer at a travel booking startup whose Android app shows Zoom Virtual Agent in a WebView. One holds details about the user; the other is a script.

The Zoom plugin's virtual-agent skill, in Anthropic's knowledge-work-plugins repository, gives each injection its own timing. The user context config should be injected before page interaction. The bridge script should be injected on the `zoomCampaignSdk:ready` event.

In the skill's seven-step Android WebView lifecycle these are steps three and four, coming after the WebView is configured and ahead of handling callbacks via `@JavascriptInterface`. For Amara, that means the user context config goes in before anyone interacts with the page, while the bridge script waits until `zoomCampaignSdk:ready` fires.